Marisol runs a small bakery and has spent years with a spreadsheet that sorts her past sales by weekday and flags slow months. It tells her what happened, but it cannot write the announcement for her new sourdough subscription, and she keeps putting that off. She wonders whether an AI tool is just a fancier version of her spreadsheet.

The tool she needs belongs to a different category, called generative AI, which includes large language models such as Claude. Other types of AI analyze data that already exists. Generative AI creates new content, and that is its defining difference. Marisol can open a conversation with Claude, describe the subscription and her customers, and ask for a draft announcement that did not exist before she asked. She then reads the draft with her own judgment before sending it, because the strongest uses of generative AI keep a person's oversight in place.